# Troubleshooting: configuration refused or ignored after upgrading the Claude Agent SDK for TypeScript to 0.3.327

**`query()`, `startup()` or `prewarm()` refuses an option.** Version 0.3.327 made a breaking change to all three functions: they began refusing options that can't be sent to Claude Code. An agent definition with a circular reference or a BigInt field is the typical case. Correct the option that the refusal names.

**Hook options that used to work are refused.** A second breaking change in 0.3.327 made arrays mandatory in two places: the value of a hook event, and the `hooks` of each matcher. A Set, a generator, a plain object, `true` or a number is refused in either position, so convert the value to an array.

**An agent's SDK MCP server is missing and a warning appears.** Servers built with `createSdkMcpServer()` were deprecated inside an agent's `mcpServers` in 0.3.327. They are ignored with a warning, while the other options still apply. Move them to the top-level `mcpServers`, keeping in mind that this gives the main session their tools.

**Code that reads the JSON-RPC `id` sees a different type.** Requests to an SDK MCP server carried a string `id` in 0.3.326, which had changed it from a number. Version 0.3.327 went back to a number. It also reverted the 0.3.326 fix for a tool result from such a server being lost, or delivered to another call, after a reconnect.

**`applyFlagSettings()` rejects.** This change came slightly earlier, in 0.3.325, and shows up when an upgrade skips versions. The call rejects when one of its values would make Claude Code discard its settings layer. Nothing from the rejected call is applied, and settings from earlier calls are kept.